Before each request, a nonprofit's fundraising director hesitates over whether to simply ask a question or hand over the whole job. Austin Lau, growth marketing lead at Anthropic, calls this the spot where most people get stuck, and his June 3, 2026 article gives a rule of thumb. Use Claude chat when what is wanted fits in a few exchanges: a question, an explanation, a brainstorm or a gut check. Use Claude Cowork when a deliverable is needed, for example a file someone will open, a deck someone will present or a spreadsheet to be sorted. He also recommends Claude Cowork for anything multi-step, anything that touches more than one file, file type or app, and anything one would describe as a task rather than a question.